When an application needs a secret of its own to send requests to Claude through the Claude API, the credential for the job is called a Developer API key. The place to generate it is the API keys page of the Claude Console, and the account doing so must have a role that permits key creation.